SVG Logo & Icon Maker is a plugin listed in the Claude marketplace on claude.com. It produces four named kinds of graphic: a logo, an icon, a badge or a label. The finished file is delivered in one of three formats, which are PNG, PDF and EPS. Its listing sits at claude.com/marketplace/plugins/svg-logo-icon-maker and carries an "Add to Claude" link.